**My skill says Blocked. Can I just upload it again?**

*I added a weekly report skill to our Claude Enterprise organization and it came back marked Blocked. I figured the scanner had a bad moment, so I was going to send the same files a second time.*

Identical files produce an identical result, so a plain re-upload won't help. **Blocked** means the skill failed Claude's skill and plugin security scan, which looks for misuse of the access a skill is given. Read the banner, which states the reason if the scan recorded one, change the files to address it, and then upload the revised version. For a weekly report skill, the fix might be deleting a step that sends the report to an outside service. Blocked plugins are repaired the same way.